# Postmortem exercise: the verifier that lost its checkpoint

This fictional incident involves a custom verifier for the Access Transparency transparency log (beta, Compliance API). A checkpoint is Anthropic's signed commitment to every log entry so far, and a consistency proof shows that the newest checkpoint extends an older one.

**What happened.** The verifier ran in a container and wrote checkpoints to local disk. A redeploy erased them. The engineer on duty looked for a way to download the previous week's checkpoint and found none.

**Why recovery failed.** `GET /v1/compliance/transparency_log/consistency?from={size}` accepts the tree size of a checkpoint the caller holds and proves forward to the latest published one. Historical checkpoints are never served. Keeping them is the caller's job.

**Second finding.** The same code raised an alarm whenever `hashes` was empty. That alarm was wrong in one ordinary case: if `from` equals the latest checkpoint's tree size, the empty proof is the expected response.

**Third finding.** The code would have requested a proof for a stored checkpoint of tree size 0. Every log extends the empty log, so the right step is to skip the request and adopt the latest checkpoint.

**Fourth finding.** All unsuccessful proofs were filed as "bad request" and closed automatically. That rule hides the event the verifier exists to catch. If the log signed a checkpoint for you and can no longer prove that it extends it, verification has failed, and the outcome is not a usage error.

**Actions.**

1. Move checkpoints to storage that survives redeploys.
2. Accept the empty proof when the two sizes match.
3. Branch on size 0 before calling the endpoint.
4. Report an unprovable signed checkpoint as a verification failure.